An operations analyst at a company on Claude's Enterprise plan opens Claude in her browser, expecting skills to come from a connected service. None show up. She considers switching to the Desktop app and asks whether that would help.

Both places had limits when Anthropic announced Skills over MCP on November 24, 2026. This beta feature lets an MCP server deliver its own skills alongside its tools. At the time of the announcement, it was not yet on the web for the Enterprise plan, which accounts for what she saw in the browser. The Desktop app doesn't support skills from connectors either, so moving there would not bring her connector's skills. The beta does cover Claude Code v2.1.331 or later in the terminal and in the Desktop app's Code tab.